After a move from `coordinator` to `multiagent_20261001` in Claude Managed Agents (beta), an agent may gain two abilities that the update never mentioned: starting workflow runs and defining its own subagents. A setting left out of the move takes its default, and these two are enabled by default. A developer who wants either ability withheld should include `{"type": "disabled"}` in the move itself, on `workflows` for the runs and on `subagents.inline_agents` for self-defined subagents.